`error.details.error_code` is the response-body field where Update Bundle Repositories, the beta Claude API endpoint that replaces a Claude Tag Bundle's GitHub repository lists, puts its specific error codes. The endpoint can also return the general HTTP errors that any method may return. Five of its codes come with HTTP status 403:

- `api_key_scope_missing`
- `claude_tag_writes_not_enabled`
- `compliance_configuration_restricted`
- `organization_level_scoped_api_key_required`
- `remote_sessions_not_enabled`